**Q: I've written plenty of IC memos by hand. How does the ic-memo skill in Anthropic's financial-services repo want the case for doing the deal laid out?**

That argument goes in section V, Investment Thesis, which the ic-memo skill in anthropics/financial-services keeps to 1 page of the investment committee (IC) memo. It has three parts. The first explains why the investment is attractive, in 3-5 pillars. The second lists the value creation levers, and the skill names organic growth, margin expansion, M&A (mergers and acquisitions) and multiple expansion. The third sets out the 100-day priorities. The section comes after Financial Analysis and before Deal Terms & Structure.